**Q: I know PDFs go to Claude as documents. For an uploaded plain-text file I assume there's some other block type, maybe `type: "file"`?**

No, it's the same block. PDFs and text documents uploaded through the Claude Files API both travel in a content block of `type: "document"`. The value `"file"` does appear, but one level down, as the type of the block's `source`:

```typescript
{
  type: "document",
  source: { type: "file", file_id: uploaded.id },
}
```

`uploaded` is the object that `client.files.upload` returned, and its `id` fills `file_id`. Put the block in the `content` array of a user message in `client.messages.create`. The Files API isn't available on Amazon Bedrock or Google Vertex AI.